Three routes are possible for a system that a plant names outside the Claude for Manufacturing plugin's four supported connectors. The system can go through `custom-connector`, stay on an export that is already running, or be marked planned because the plant has said it is moving systems. The route fills the third of four columns (System, What exists, Route, Next step) in a single table where each named system gets its own row. That table is the output of Step 12, Connector options, in the plugin's `onboarding` skill.